The web fetch tool, which lets Claude read webpages and PDFs, is set up differently in the two Claude Platform products. In the Messages API it is enabled by adding a `web_fetch` tool to the request's `tools` array, as in this Python SDK argument:

```python
tools=[{"type": "web_fetch_20260318", "name": "web_fetch"}]
```

In Managed Agents it is on by default in the agent toolset, where it comes without `max_uses`, `citations` or `cache_control`.